**Q: Can the AI Team Chat bot in the Zoom plugin look up a colleague? What would that flow be?**

The Team Chat bot use case in the Zoom plugin of Anthropic's knowledge-work-plugins repository illustrates a user lookup under the title "Find User and Start DM". Its example query is:

```
/bot who is John Doe?
```

First, the zoom-team-chat skill receives the query. The large language model (LLM) then identifies a "find_user" intent, and the zoom-rest-api skill searches users. Finally, zoom-team-chat shows the user info with a "Send DM" button.

This chain is given as an outline of steps. The use case's sample webhook handler branches only on the `create_meeting` intent and sends other replies as text, so a builder would add the "find_user" handling.